**Postmortem example: a prune command that emptied live workspaces**

This illustrative incident concerns self-hosted Claude Managed Agents running on Docker Compose.

**Summary.** An on-call engineer freed disk space with `docker volume prune --all`. Several users then found that their sessions had lost files.

**What led to it.** The disk alert was legitimate. Session volumes live on the same disk as the database and nothing caps their size, so a full disk can stop the database.

**The wrong inference.** The engineer saw few sandboxes running and assumed the remaining volumes were leftovers. On Docker Compose, as on Kubernetes, every session has its own `/workspace` volume, and the sandbox stops whenever the session is idle. The next sandbox is meant to pick up the same files. A volume without a running sandbox is therefore normal for a live session between turns, and the prune deleted the files of such sessions.

**Impact.** A session that continues without its volume gets new clones of its repositories and none of its other files. Work that agents had already pushed was safe in the remote repositories. Uncommitted edits and generated files did not come back.

**Actions.**
1. `docker volume prune --all` is banned on the Docker host.
2. Investigation of disk usage starts with the command below, which shows the size of each volume.
3. The database disk is monitored so that space is freed as it runs low, before it fills.

```
docker system df -v
```